**Where to look: a reader's index to hill-climb results**

This index is for someone who did not run the `/claude-api hillclimb` loop but must approve its outcome. The loop improves a Claude-powered app against a fixed eval over several rounds and ends with three documents.

| Your question | Where the answer is |
|---|---|
| What is the short version? | The text report: the PR description if a pull request was wanted, otherwise a markdown file |
| What is the final status of the run? | The table at the top of `narrative.md` |
| What should be adopted? | **Recommended change** in `narrative.md` |
| How does it compare with the starting point? | **Versus baseline** |
| How solid is the evidence? | **Why trust this** |
| Which other ideas were attempted? | **What else was tried** |
| What happened on one specific case? | `report.html` |

The four bold headings form the executive summary, which follows the status table in the last rewrite of `narrative.md`.

Expect pointers in the text report where you might expect transcripts. It is a brief companion, prepared alongside the other two files, and it refers you to `report.html` for transcripts if the full viewer was built, or for trace files if the lite one was. `report.html` itself is regenerated one final time after `narrative.md` is rewritten, by the full or lite builder as in the loop's rounds.

One item deserves a direct question: did a grading rubric change during the run? If so, rounds scored before the change were not valid automatically. Everything had to be re-graded, the shift measured, and a decision reached with the app's owner on whether those rounds still stood.